**How do I ask users for settings when they turn on my plugin?**

*Right now my README tells people to hand-edit `settings.json` with their endpoint. Does Claude Code have anything friendlier for plugins?*

Yes: `userConfig` in the plugin manifest, `plugin.json`. It declares the values your plugin needs, and Claude Code prompts the user for them when the plugin is enabled, so nobody edits `settings.json` by hand.

```json
{
  "userConfig": {
    "api_endpoint": {
      "type": "string",
      "title": "API endpoint",
      "description": "Your team's API endpoint"
    }
  }
}
```

Each key, like `api_endpoint` here, is an identifier built from letters, digits and underscores. A digit can't come first, so `2fa_code` is out, and so is a hyphenated name like `api-endpoint`.